**Adding rules versus overriding values in the TypeScript Agent SDK**

Two things can happen when configuration given in code meets the user, project and local settings files on disk. Permission rules accumulate, so the rules from the files remain and the ones supplied in code join them. Most single values are overridden instead, with Claude Code preferring the one supplied in code. In the TypeScript Agent SDK, rules are added through `allowedTools` or `settings`, and the overriding of single values comes from the `settings` option.